**We'd have to build everything for journal entries and reconciliations from scratch, wouldn't we?**

No. Anthropic's guide "The AI investment firm" names Anthropic's finance plugin as a starting point for three tasks in a fund's month-end close: journal entries, reconciliations, and variance analysis. The guide describes the plugin as a place to begin, and it pairs it with something specific to the firm: the finance team saves its own month-end checklist as a skill, and Claude works through that checklist using the firm's books or shadow books and the administrator's extracts, preparing materials for the team to review.